**Rewinding files once the response loop has ended**

Once a Claude Agent SDK application finishes looping over a response, its connection to the CLI process is closed. Restoring files to a checkpoint at that stage needs a new query that resumes the session, and an empty prompt opens the connection. This TypeScript code uses a session ID and a checkpoint UUID captured from the earlier stream:

```typescript
const rewindQuery = query({
  prompt: "",
  options: { enableFileCheckpointing: true, resume: sessionId }
});

for await (const msg of rewindQuery) {
  await rewindQuery.rewindFiles(checkpointId);
  break;
}
```

Calling `rewindFiles()`, or Python's `rewind_files()`, on the finished response produces the error "ProcessTransport is not ready for writing".